**Allowing routines that run Claude Code on a schedule or webhook**

Running Claude Code autonomously in the cloud, either on a schedule or when a webhook fires, is done through routines. Whether a Claude Enterprise member on a custom role can create them is set by the Scheduled tasks capability, which was called Routines before. An admin who disables it should expect two side effects: Cowork in the cloud loses its scheduled tasks, and the new unified Claude experience loses its scheduled routines.